**`cost_report()` and `user_cost_report()` in the Anthropic Rust SDK**

Under `client.beta().organization().analytics()`, the Anthropic Rust SDK exposes `cost_report()` and `user_cost_report()`, two beta resources that have one method each, `list`. Calling `cost_report().list(CostReportListParams)` issues `GET /v1/organizations/analytics/cost_report`, and the awaited result is `Page<BetaAnalyticsCostReportTimeBucket>`. Calling `user_cost_report().list(UserCostReportListParams)` issues `GET /v1/organizations/analytics/user_cost_report`, and the awaited result is `Page<BetaAnalyticsCostUsersItem>`. Each method accepts its own parameter type.

```rust
// params: CostReportListParams
let report = client
    .beta()
    .organization()
    .analytics()
    .cost_report()
    .list(params)
    .await; // Page<BetaAnalyticsCostReportTimeBucket>
```